To leave a slow tool call open on the Claude Messages API, send a `tool_result` block that has `status: "running"`. To close the call, send any `tool_result` block other than that kind. For a test run on Claude Opus 5, the block saying the tests are under way keeps the call alive, and the block with the finished report ends it. Async tools, available on select models, name the first kind a running result and the second a final result.